To remove a Zoom meeting from code, a backend issues an HTTP DELETE against the meeting's own URL, `https://api.zoom.us/v2/meetings/{meetingId}`, and carries its access token in the header `Authorization: Bearer {accessToken}`. That is the approach shown by the partner-built Zoom plugin for Claude (anthropics/knowledge-work-plugins) in its meeting-automation guide. The URL there also includes the query parameter `schedule_for_reminder`, filled from a flag named `notifyHosts` whose default in the example is `true`. The function that packages the request is `deleteMeeting`.

```javascript
// Delete meeting
async function deleteMeeting(meetingId, notifyHosts = true) {
  await axios.delete(
    `https://api.zoom.us/v2/meetings/${meetingId}?schedule_for_reminder=${notifyHosts}`,
    { headers: { 'Authorization': `Bearer ${accessToken}` }}
  );
}
```